A houseplant-care app writes watering and light advice with the Claude API, and its developer has set up a second model to score how helpful each tip is. The plan is to start rewriting the prompt tomorrow and keep whichever version scores higher. Nobody has yet checked whether the scorer's idea of "helpful" matches a person's.

A model that grades outputs this way is an LLM judge, and it needs calibration against human labels before its scores steer any change. Take a few dozen cases and have a human label them independently. Run the judge on the same cases, then report how often the two agree. Look at the clear-cut cases in particular: agreement well below about 90% on those means the judge prompt needs another iteration first. The prompt rewrites wait until the judge prompt has been revised and agreement measured again.